# Troubleshooting: sub-agent work goes missing in the Claude Agent SDK for Python

A sub-agent is a helper agent to which Claude hands part of a task. Some sub-agents run in the background and can still be busy when a `ResultMessage` arrives.

**Symptom: background results never arrive.** An application reads `receive_response()`, sees the `ResultMessage`, calls `disconnect()`, and the background work Claude started is gone. Version 0.2.194 added the `wait_for_background_agents` option for this case. Once it is enabled, `receive_response()` continues reading past the `ResultMessage` for as long as background sub-agents are running, and it yields each result as that sub-agent finishes. With the option off, disconnecting could lose that work silently.

**Clue in the logs.** The same release, 0.2.194, made the SDK log a warning whenever it has to stop a CLI that is still running. Look for that warning around the call to `disconnect()`.

**Symptom: the transcript shows nothing of what a sub-agent wrote or thought.** Version 0.2.140 introduced `forward_subagent_text`, a boolean on `ClaudeAgentOptions` and the counterpart of `forwardSubagentText` in the TypeScript SDK. It sends the sub-agent's text and thinking blocks into the stream as messages, which lets an interface render the whole nested transcript.

```python
from claude_agent_sdk import ClaudeAgentOptions

options = ClaudeAgentOptions(forward_subagent_text=True)
```

**Symptom: a turn appears that the application never submitted.** Inspect `origin` on the `UserMessage` or `ResultMessage`. The field arrived in 0.2.137 with the type `MessageOrigin | None`, so handle `None`. It tells application-submitted prompts (`"human"`) apart from background-task notifications, scheduled triggers, peer messages and other turns injected by the session. That release also exported `MessageOrigin`, `MessageOriginKind` and `TaskNotificationOriginSubkind`.